Letting Claude run shell commands and edit files in a sandbox on the Claude API takes a single two-field entry in the request's `tools` list. One field, `type`, selects which version of the tool you get, and the other, `name`, accepts only the value `code_execution`. No further parameters are required. In the Python SDK, the argument to `client.messages.create` that enables the code execution tool looks like this:

```python
tools=[{"type": "code_execution_20250825", "name": "code_execution"}]
```